Developers working at a command line can follow a Claude Managed Agents (beta) session right in the terminal. They can also launch the Claude Console's session viewer from there, as an alternative to going through the Sessions page at `platform.claude.com/sessions`. Both options come from one command in the `ant` CLI, which is `ant beta:sessions connect`.